**Q: I keep seeing Superdesign mentioned alongside Claude plugins. What is it actually for?**

Superdesign is a design plugin listed in the Claude marketplace. Its purpose is to design or redesign three kinds of work: frontend UI, presentations and marketing graphics. The word "redesign" matters, because it means the plugin covers reworking an existing interface, deck or graphic as well as producing a new one. The work happens on the Superdesign infinite canvas, which is the workspace the plugin designs on. The marketplace page at claude.com/marketplace/plugins/superdesign has an "Add to Claude" button for adding it.